The automatic plaintext fallback in MCP Inspector v2 writes secrets to an unencrypted `~/.mcp-inspector/secrets.json` when the OS keychain is unreachable. Any one of three measures closes it:

* Restore a keychain: install libsecret and run a Secret Service such as `gnome-keyring`, or run inside a desktop session.
* Encrypt the file with a generated key in `MCP_INSPECTOR_SECRET_KEY_FILE`.
* Set `MCP_INSPECTOR_SECRET_STORE=memory`, which means entering secrets again each session.